**`updates` on a `ClaudeOrganizationSettingsUpdated` activity (Compliance API)**

`ClaudeOrganizationSettingsUpdated` is one of the activity objects that `GET /v1/compliance/activities` can return in its `data` array. It carries an array called `updates`, and each entry describes a changed organization setting. The entry's `type` string names the setting. Most entries also hold `current_value`, the value after the change, and `previous_value`, the value before it. Both fields are optional and can be null.

```json
{
  "type": "claude_ai_chat_sharing_enabled",
  "current_value": true,
  "previous_value": false
}
```